**Troubleshooting: session threads in beta Managed Agents (Anthropic TypeScript SDK)**

A thread is an object nested under a Managed Agents session, with its own ID and its own events. These entries cover mistakes that come from treating a thread like a session.

*Symptom: a hand-built URL for a thread's event stream is wrong.*
The session stream lives at GET /v1/sessions/{session_id}/events/stream, so it is tempting to write `.../threads/{thread_id}/events/stream`. The thread stream has no `/events` segment. Its endpoint is GET /v1/sessions/{session_id}/threads/{thread_id}/stream. Calling `client.beta.sessions.threads.events.stream(threadID, { ...params })` uses that path and returns `BetaManagedAgentsStreamSessionThreadEvents`, a different type from the `BetaManagedAgentsStreamSessionEvents` that `client.beta.sessions.events.stream(sessionID, { ...params })` returns.

*Symptom: confusion about whether the thread list path also drops `/events`.*
It does not. `client.beta.sessions.threads.events.list(threadID, { ...params })` calls GET /v1/sessions/{session_id}/threads/{thread_id}/events. Its result is `BetaManagedAgentsSessionEventsPageCursor`, the same page type returned by `client.beta.sessions.events.list(sessionID, { ...params })` for GET /v1/sessions/{session_id}/events.

*Symptom: `threads.events.send` cannot be found.*
Thread events offer only `list` and `stream`. The `send` method exists on session events.

*Symptom: `threads.create`, `threads.update` or `threads.delete` cannot be found.*
None of those is among the thread methods. `client.beta.sessions.threads` provides three:

- `list(sessionID, { ...params })` calls GET /v1/sessions/{session_id}/threads and returns `BetaManagedAgentsSessionThreadsPageCursor`.
- `retrieve(threadID, { ...params })` calls GET /v1/sessions/{session_id}/threads/{thread_id} and returns `BetaManagedAgentsSessionThread`.
- `archive(threadID, { ...params })` calls POST /v1/sessions/{session_id}/threads/{thread_id}/archive and also returns `BetaManagedAgentsSessionThread`.

Only `list` starts from the session ID; the other two start from the thread ID.